A certificate authority (CA) can be inactive on a Claude Enterprise MCP tunnel because nobody added it, or because it was revoked or has expired. An Owner fixes the first case by adding your own CA to the tunnel, and the other cases require a replacement CA. When `tls handshake failed` repeats per request in the proxy log, test for this cause by matching the printed CA fingerprint against the **Certificates** list on the tunnel's page.